**Granting the replacement repository and dropping the archived one**

A Claude Tag Bundle has write access to `acme/api`. That repository is renamed `acme/api-v1`, and a fresh repository claims the name `acme/api`. To grant the fresh one alone, send these bodies in order:

```json
{"repositories": ["acme/api", "acme/api-v1"]}
```

```json
{"repositories": ["acme/api"]}
```

The first grants both repositories. Skipping it makes the second fail with `repository_renamed`, which maps `acme/api` to `acme/api-v1`, and sending just `acme/api-v1` would change nothing. Both bodies go to Update Bundle Repositories in the beta Claude Tag API, available to Claude Enterprise organizations only.